With a fresh key in hand and ten minutes before a demo, a developer building a cost-center mapping tool for a brewery group wants one terminal command that shows which Claude organizations the group has.

List organizations, an endpoint of the Compliance API, returns every organization that the key covers. This cURL call does it:

```bash
curl --fail-with-body -sS \
  "https://api.anthropic.com/v1/compliance/organizations" \
  -H "x-api-key: $ANTHROPIC_COMPLIANCE_ACCESS_KEY" \
  -H "anthropic-version: 2026-10-21"
```

The environment variable must hold a Compliance Access Key (`sk-ant-api01-...`) with the `read:compliance_org_data` scope. An Admin API key returns 403 Forbidden.

The JSON response has three top-level fields. `data` is an array of organization records, each with `uuid`, `name`, `created_at`, and `organization_type`. `has_more` says whether further pages exist, and `next_page` holds the token for fetching the next one. On the last page they read `false` and `null`.